One paragraph in a Claude Academy lesson has stopped a warehouse supervisor three times. The rest of the lesson is clear, so he wants help with those few lines only, without retyping them anywhere.

Claude Academy offers help on a selected passage. He selects the text in the lesson, and a toolbar appears with three choices. "Visualize" turns the passage into a diagram, "Quiz me" tests him on it, and "Ask Claude" lets him ask a question. He clicks whichever suits the problem: the diagram first, perhaps, and the quiz once the idea has settled.

On Team and Enterprise plans, this works after an owner has turned on Claude in Academy, the organization setting for these features. He needs an eligible seat and must be signed in with his account in that organization.